A coffee roaster mails a printed prompt guide to each employee who starts using Claude. The mailing job watches invitations and fires when one is accepted, yet some newcomers never receive a guide.

The job assumes there is a single door into the company's Claude Enterprise (claude.ai) organization. Accepting an invite is one route to membership. Where the organization has single sign-on configured, as the roaster does, a person can also become a member that way, so a feed of `accepted` invites may miss them.

Watching the member list solves it. The Admin API's `GET /v1/organizations/users` returns the organization's members, most recently added first, and needs an Enterprise Admin API key with `read:members`. The job can store the member IDs it has already handled and mail a guide for every new `id` that appears.